**A support reply that would send the customer the wrong way**

A customer reports that requests through your app are failing, and your support team is about to tell them to raise their spend cap for the app. With Claude Platform's linked billing beta, that advice fails when the exhausted limit is the monthly spend cap of your own organization's usage tier. The customer can't fix that. You request a higher monthly spend cap, or you wait until the next month begins (UTC). The Claude API marks this case with a 429 and the code `enforced_spend_limit_reached`.